Lucía runs infrastructure for a game studio and wants one terminal command that assigns the studio's own Cloud Storage bucket to European traffic for Claude on Google Cloud's Agent Platform.

The Claude API's beta Update Google-Managed Project Data Controls endpoint does this. The base curl pattern is:

```bash
curl https://api.anthropic.com/v1/organizations/providers/google/projects/$PROJECT_NUMBER/data_controls \
    -H 'Content-Type: application/json' \
    -H 'anthropic-version: 2026-10-21' \
    -H 'anthropic-beta: google-managed-data-controls-2026-09-01' \
    -H "Authorization: Bearer $ANTHROPIC_API_KEY" \
    -d '{}'
```

The JSON after `-d` is where `cmek` (the customer-managed encryption key control), `storage` (the customer-owned storage control), or both are sent. Lucía replaces `{}` with:

```json
{"storage": {"type": "enabled", "buckets": {"eu": {"project_number": "123456789012", "bucket_name": "studio-eu-bucket"}}}}
```

Leaving out `cmek` keeps the key control as it is. A bucket can serve only one region. Her organization must have proved that it owns the project, and her credential must identify a user or service account, since an Admin API key gets a `403` error.